When a developer adds a slash command to a new Claude Code plugin, the choice of where to put the file does not change how the command is loaded. The example-plugin in the anthropics/claude-plugins-official repository states: "Both are loaded identically — the only difference is file layout." It still recommends one of the two options for new plugins, which is a directory per command holding a `SKILL.md` file, written as `skills/<name>/SKILL.md`. The other option, `commands/*.md`, is the one that the plugin calls legacy.